**Response fields of List API Keys (Claude API)**

The response of `GET /v1/organizations/api_keys`, the Claude API's List API Keys endpoint, has four top-level fields:

- `data`: an array of APIKey objects.
- `first_id`: a string or null, the first ID in `data`.
- `last_id`: a string or null, the last ID in `data`.
- `has_more`: a boolean indicating whether more results exist in the requested page direction.